**Stopping a prompt when its hook runs out of time**

By default, a slow prompt check in Claude Code lets the prompt through. If a command, HTTP, or MCP tool hook on `UserPromptSubmit` exceeds its timeout, Claude Code cancels it, drops whatever it produced (such as `additionalContext`), and delivers the prompt to Claude anyway. You learn of this from a transcript notice identifying the hook, the timeout, and the discarded output. Command hooks with `async: true` aren't subject to this rule. To have the prompt blocked rather than passed along in that situation, set `onFailure: "block"`.